Each Transcript in Enterprise Frontier Safeguards (beta) is a JSON object holding one message from a Safety Case, and the Safety Case file points to it through `object_key`. Its `request` and `response` follow the Messages API's format. `request` includes the `metadata` parameter that you sent, where `user_id` is found, and `response` can be `null`. The copy is not exact: Anthropic redacts MCP server tokens, removes thinking blocks, and may show an image or a document as a placeholder.